**Q: I planned to skip the custom key so that nothing permanent gets switched on during EFS setup. Does that keep Access Transparency off?**

Skipping the key isn't enough. Access Transparency records Anthropic personnel access to the data it covers, and it can't be turned off once it's on. In an Enterprise Frontier Safeguards (EFS, in beta) setup on Claude Platform on AWS, two steps can turn it on permanently: attaching a customer-managed key and using customer-owned storage, meaning your own bucket. Of the setup steps, only the key is optional, so the storage step remains. Leaving the key out does avoid two other effects: attaching a key is itself permanent, and it turns off some features.